**Five cents to reread 200,000 cached tokens**

An agent whose 200,000-token history is served entirely from cache pays $0.05 USD to have Claude Fable 5.1 read it again. The arithmetic comes from that model's cache read price of $0.25 USD per million tokens, or 2.5 percent of its input price. Other models have their own cache read prices. At this level, a team that condenses its history early purely for savings may give up intelligence for the wrong reason. The step to retune is compaction: try triggering it later in the conversation and compare the results.